Two weeks of social media posts can be built from a website URL, from an article, or from a launch. That is the claim made in the Claude marketplace listing for the plugin called Social Media & Scheduling - Automations.app. Someone who has an article and wants a fortnight of posts drawn from it is describing the task the listing says this plugin performs.